# Design note: user profile IDs decide who is billed

This note is for a platform adopting Anthropic's linked billing (beta), where customers link their Claude Console organization to the platform's OAuth app and pay Anthropic directly. A *user profile* is the record that the platform creates for a paying customer organization.

## The mapping is one to one

Within a single app, a customer organization has one profile and a profile has one customer organization. Anthropic refuses a link when the organization is already linked to the app through a different profile, and a profile that is already linked can't take on a second organization. Moving a link means unlinking first and then linking again.

## One ID for linking and for requests

The profile ID that starts a customer's link must be the one named on that customer's requests. Two mistakes have different outcomes:

| Profile named on a customer-paid request | Result |
|---|---|
| A profile with no link | Refused with a 403 error, even when the customer's Console shows the platform as Linked |
| Another customer's profile | Billed to that other customer |

The second case charges the wrong organization, so our request builder should read the profile ID from the same stored record that the linking flow used.

## Two kinds of request

- **Customer-paid:** send the customer's profile ID, the billing beta header, and `billing_policy` with `bill_to` set to `user_profile`.
- **Platform-paid:** send the request with no `billing_policy`.

Any request that uses billable code execution has to take the platform-paid path. If it is marked customer-paid, the API returns a 400 error.